**Q: Small team, first agent deployment. Can the agent just use a static API key to reach our database and APIs for now?**

Anthropic's guide "Zero Trust for AI Agents" says no. Static API keys and shared service-account passwords are among the first things an attacker with model-assisted code analysis will find, so the guide no longer counts them as a legitimate entry point, not even at Foundation, its tier for smaller deployments and initial implementations. The new baseline for agents proving their identity to databases, APIs and other services is short-lived, narrowly scoped tokens issued by an identity provider. Rotation does not fix a static key: the guide says to treat API keys with rotation policies as a known gap rather than a legitimate Foundation posture.